**Can parallel tool calls be switched off?**

*A coworker told me that on the Claude API you have no say over whether tools get called in parallel. I'd like them off for one workflow. Is he right?*

He's mistaken. Parallel tool calls in Claude's tool use are something you can enable or disable, so turning them off for your workflow is possible. On Claude Platform the topic goes by the name parallel tool use, which is the term to search for.

Besides enabling and disabling, Anthropic's guide on parallel tool use covers how to format parallel calls, gives guidance on message history, and includes troubleshooting: https://platform.claude.com/docs/en/agents-and-tools/tool-use/parallel-tool-use